# How to hand over the Primary Owner role in Claude for Government

Primary Owner is the organization role in Claude for Government that can do everything an Owner can, and can also grant or remove Primary Owner itself. These steps transfer it when the organization has a single active Primary Owner.

1. **Have the Primary Owner start.** An Owner can switch people between User and Owner, but cannot grant or take away Primary Owner.
2. **Confirm that the successor is active.** A deactivated user can't become Primary Owner, so reactivate the account first.
3. **Promote the successor.** On the **Users** page of the organization admin portal, choose Primary Owner in the **Role** dropdown on their card. Role changes apply immediately. An organization may hold up to three active Primary Owners, so a second one fits.
4. **Demote the original.** This works only after step 3, because the dropdown refuses to demote the only active Primary Owner. Nobody can edit their own role, so the newly promoted Primary Owner makes this change.

The same dropdown handles ordinary promotions. Someone raised from User to Owner can open the admin portal once they refresh.

## When no Primary Owner can sign in

The way back depends on billing.

- **The organization does not manage its own billing account:** ask a tenant administrator, who holds a separate tenant-level membership, to promote a replacement.
- **The organization manages its own billing account:** contact Anthropic to have a new Primary Owner appointed.

While the appointment is pending, Owners and tenant administrators can go on managing users and settings.